"Bash session restarted" is what Anthropic's Python example for the Claude API bash tool reports back when Claude asked for a new shell and no command was executed. Before that text is returned, the old shell is replaced: `self.process.kill()` ends it, `self.process.wait()` waits for it to exit, and `self.__init__()` launches another. Those three calls make up `bash_session.restart()`, chosen by this branch:

```python
if content.input.get("restart"):
    bash_session.restart()
    result = "Bash session restarted"
else:
    command = content.input.get("command")
    result = bash_session.execute_command(command)
```

The trigger is the `restart` field in the `tool_use` block's input.